**Q: My table cells came out with black backgrounds. What table styling does the S&P Global tear-sheet skill call for?**

Check the shading type first. The `tear-sheet` skill in the S&P Global plugin (anthropics/financial-services) requires `ShadingType.CLEAR` in docx-js and never `SOLID`, because SOLID causes black backgrounds. Its banner code shows the shape:

```javascript
shading: { type: ShadingType.CLEAR, color: "auto", fill: COLORS.PRIMARY },
```

For financial tables, the skill specifies a #D6E4F0 header row with bold dark text and body rows alternating between white and #F2F2F2. Borders are thin #CCCCCC lines (`BorderStyle.SINGLE`, size 1). Cell padding is 40 DXA top and bottom and 80 DXA left and right, and all numeric columns are right-aligned.